**What to check first when a self-hosted agent server misbehaves**

Before digging into a failure, find out whether an upgrade or rollback is still in progress. If neither is, verify that the deployment is on the latest release, which is the opening step for diagnosing self-hosted Claude Managed Agents. A team that doesn't have the self-hosted product yet obtains it by contacting its Anthropic account team and asking for access.